**Decision guide: `"error"` or `"drop_block"` for preserved thinking**

On Claude API models with preserved thinking, among them Claude Fable 5.1, Claude Mythos 5.1, Opus 5.5+ and Sonnet 5.5+, a `thinking` block is valid only if the system prompt, tools and messages before it come back as they were when it was produced. A difference is called a prefix mismatch, and `prefix_mismatch_behavior` controls the response to it.

| Situation | Setting |
|---|---|
| Production, where a mismatch can only mean a bug | `"error"`: the request fails loudly |
| Production, with a measured cause still unfixed | `"drop_block"` as a stopgap: reasoning after the edit point is lost, service continues |
| CI | `"error"`, replaying one multi-turn capture per traffic class |

**Is a known cause still live?** Then `"error"` is ruled out for production. It fails requests that carry a mismatch, and an unfixed cause keeps producing them.

**Do you want new edits caught before release?** CI is the home for `"error"`. When a change introduces a fresh edit to earlier content, the replay fails and so does the build.

**Could you leave the field out and take the default?** No. The default is not the same across models or surfaces, so omission does not select one known behavior. It can even mean that the check is only recorded and never enforced. Name one of the two values in the request.

**What should be logged?** Both settings need logging. Capture the `input_transformations` entries that come back in responses, or the 400 errors, so the effect of the chosen setting is visible in your own records.